Concluding from lot evidence that a supplier caused a defect depends on lot-clustering analysis, and that analysis needs the nonconformance report (NCR) to name a lot. Without a `lot_number`, the clustering cannot be run, so lot evidence cannot support a supplier-caused determination. The missing field does not stop the investigation; the skill carries on in a degraded mode. That skill is `root-cause-capa`, and the rule comes from the NCR contract in the claude-for-manufacturing plugin, part of the anthropics/claude-plugins-official repository on GitHub.